The WACC vs terminal growth table in Anthropic's dcf-model skill (anthropics/financial-services repository) recalculates the implied share price in each cell. WACC, the weighted average cost of capital used as the discount rate, comes from the row header, such as `$A88`. Terminal growth comes from the column header, such as `B$87`. For cell B88, where WACC is 8.0% and growth is 2.0%, the example structure adds the present values (PV) of free cash flows (FCFs) to terminal value, subtracts net debt and divides by shares:

```
=([SUM of PV FCFs using $A88 as discount rate] + [Terminal Value using B$87 as growth rate and $A88 as WACC] - [Net Debt]) / [Shares]
```